**Q: I saw Wedia Group listed as an Anthropic customer. What kind of company is it, and what does it use Claude for?**

A: Wedia Group is a software company based in Europe, listed as small in size in Anthropic's customer case study about it. It provides digital asset management (DAM) solutions, which its clients use to organize, search and make use of their visual content. Wedia powers its platform with Claude in Amazon Bedrock. The aim is to improve three things for clients: metadata generation, multilingual support and the overall user experience. Anthropic files the case study under the Claude Platform product and titles it "Wedia Group advances digital asset management with Claude."